**Q: Which tools does Defense.com Threat Analysis give Claude for looking up threats? Exact names, please.**

Eight of the tools in Defense.com Threat Analysis, the Claude marketplace plugin that connects Claude to a Defense.com portal, are for querying threats:

- `get_biggest_risks`
- `get_new_threats`
- `get_threat_to_remediate_first`
- `search_threats_by_keyword`
- `get_latest_detections`
- `get_threats_by_assignee`
- `get_threats_by_source`
- `get_threat_details_with_context`

These make up half of the sixteen tools on the plugin's listing. The other eight are `get_workload_analysis` and seven tools for security training and awareness. The listing describes the query side of the plugin as covering open threats, security issues and remediation status, with filters for risk level, source type, assignee or keyword.